**Reading `prefix_diff.py` output line by line**

`prefix_diff.py` is the diff script used in a Claude API preserved-thinking migration, where edits to sent history invalidate `thinking` blocks on models such as Claude Fable 5.1. Its input is a conversation's first-break pair, the two requests across which reasoning first broke. For every edit to the already-sent prefix it prints one attribution line, for example:

```
system[0] changed at char 78
messages[0] (user) content[0] (text) changed
messages[2] (user) content[1] (text) removed
```

Three lines mean three edits, and each points to one site in the code that builds the requests.